Marcus, an IT administrator at an insurance firm, has been asked to make the company's plugin catalog appear in Claude Code on every engineer's machine under the name `internal-tools`. The catalog is a repository on a self-hosted GitHub Enterprise Server (GHES) instance, and he needs the exact configuration.

The place for it is the `extraKnownMarketplaces` setting in Claude Code managed settings, which pre-registers a plugin marketplace. The marketplace name is the key, the source type is `git`, and `url` holds the full address:

```json
{
  "extraKnownMarketplaces": {
    "internal-tools": {
      "source": {
        "source": "git",
        "url": "https://github.example.com/platform/claude-plugins.git"
      }
    }
  }
}
```

Marcus swaps in his own hostname and repository path. He keeps the full URL because the `owner/repo` shorthand points to github.com. Team and Enterprise plans include GHES support.